Halfway through setting up a new Amazon S3 bucket for a fashion resale app's Claude workspace, an engineer sees Terraform waiting for confirmation. The plan mostly adds resources, but it also lists some to destroy, and this is the very first run.

He should not confirm. The file came from the Claude Console's **Connect storage** dialog and sets up customer-owned storage for Enterprise Frontier Safeguards (EFS, in beta), which keeps a workspace's Sealed Safety Data in a bucket in your own cloud account. The rule for this file is to stop if the first plan shows anything to destroy.

Reading the plan isn't limited to the first run either. Before typing `yes`, review it on that apply and on every later one. It also helps to check that the file sits in an otherwise empty folder, because Terraform loads every `.tf` file there.